# How to upgrade the Anthropic Python SDK from August's 0.x releases to 1.x

The Anthropic Python SDK (anthropic-sdk-python) crossed its first major version boundary in August 2026. These steps suit a project that sits on a late 0.x release and wants to reach 1.1.0.

1. **Note what your current release already has.** Version 0.121.0, dated 2026-08-07, added support for session budgets, the advisor tool, pinned inference location and automatic loading of skills from GitHub. A project that only needs those four things got them before the major release.

2. **Check your Files and Skills usage.** Version 0.124.0 (2026-08-19) marked the Files API and the Skills API as generally available (GA). The same release added the computer use and browser use toolsets.

3. **Read the migration guide before installing 1.0.0.** Version 1.0.0 came out on 2026-08-20 and moved the client to httpx2. It was flagged as a breaking release and carried some minor breaking changes besides the httpx2 move. The migration guide in the SDK's repository holds the details, so compare your code against it before changing the pin.

4. **Raise the pin and rerun your tests.** A requirements line such as the following selects the next release after the break:

```
anthropic==1.1.0
```

5. **Adopt the 1.1.0 additions you need.** That release, dated 2026-08-26, added a thinking display mode called `updates`, which was a beta feature. It also added support for Organization API endpoints and filled in `anthropic-beta` values that had been missing.

Of the four releases named here, only 1.0.0 was marked as breaking, which makes step 3 the one that needs scheduled review time.